The front-desk coordinator of an architecture firm keeps a guest list by hand. She asks a colleague to automate it so that she can invite guests, see who is expected at a location, correct details and cancel visits.

Her colleague finds the calls under the Visitor Management tag of the Zoom Rooms API, as inventoried in the Zoom plugin's `rooms.md` (anthropics/knowledge-work-plugins):

```
GET    /visitor/invitation                  invitationList
POST   /visitor/invitation                  createInvitation
GET    /visitor/invitation/{invitationId}   getInvitation
PATCH  /visitor/invitation/{invitationId}   updateInvitation
DELETE /visitor/invitation/{invitationId}   deleteInvitation
```

GET on the bare path returns a list of visitors by location, and POST on it sends an invitation. The three calls that carry `{invitationId}` act on one invitation: GET reads its details, PATCH updates it and DELETE removes it. All five paths sit under `https://api.zoom.us/v2`, and the exact scopes for each operation should be checked on the Zoom API Hub first.